**Which apps can use MCP resources and prompts**

Resources and prompts on an MCP server, meaning attachable data and saved messages, don't work in every app. They are available, together with tools, in both the Claude app and Claude Code. A custom app built with the Claude API is more limited if it relies on the beta feature that manages the server connection on its behalf: for now, tools are all it can use. That feature is called the MCP connector.